One printed line per row, holding the project ID, the cost code and the amount, is a quick way to inspect a Claude Enterprise cost report split by claude.ai project and project tag. Falling back to empty dictionaries keeps the Python loop running on rows that have no tag value.

```python
import anthropic

client = anthropic.Anthropic()
rows = client.beta.organization.analytics.cost.list(
    starting_at="2026-11-01T00:00:00Z",
    ending_at="2026-12-01T00:00:00Z",
    group_by=["claude_project_id", "tags.claude_project[cost_code]"],
    limit=1000,
)
for row in rows:
    tags = row.group.tags or {}
    cost_code = tags.get("claude_project", {}).get("cost_code")
    print(f"{row.group.claude_project_id}, {cost_code}: {row.cost.amount}")
```

This beta Usage and Cost Analytics API report exposes those values through `row.group` and `row.cost`.